`client.Files.Upload` and `client.Messages.Create` are the pair of calls that put a PDF in front of Claude through the Claude Files API in C#. The first takes a `FileUploadParams` and returns a `FileMetadata`. The second takes a `MessageCreateParams` that names the file by the metadata's `ID`. Anthropic C# SDK 12.41.0 or later is required, and no beta header is sent.

```csharp
FileMetadata meta = await client.Files.Upload(new FileUploadParams
{
    File = new BinaryContent
    {
        Stream = File.OpenRead("doc.pdf"),
        FileName = "doc.pdf",
        ContentType = new("application/pdf"),
    },
});

var message = await client.Messages.Create(new MessageCreateParams
{
    Model = "claude-opus-5-6",
    MaxTokens = 1024,
    Messages =
    [
        new UserMessageParam
        {
            Content = new List<ContentBlockParam>
            {
                new DocumentBlockParam { Source = new FileDocumentSource { FileID = meta.ID } },
                new TextBlockParam { Text = "Summarize this document." },
            },
        },
    ],
});
```